To hand Claude Opus 5.6 a new operator rule from Python and print the reply, build the history up to the latest user turn and add one more dictionary whose role is `"system"` and whose content is a string. The response arrives as a list of blocks, so the loop checks `block.type == "text"` before printing `block.text`. The added dictionary is a mid-conversation system message, and the Anthropic Python SDK sends it through `client.messages.create`.

```python
client = anthropic.Anthropic()

messages = [
    {"role": "user", "content": "Write a lookup for users by email."},
    {"role": "assistant", "content": "Which database table holds the users?"},
    {"role": "user", "content": "The accounts table."},
]
messages.append(
    {"role": "system", "content": "From now on, write all SQL as parameterized queries."}
)

response = client.messages.create(
    model="claude-opus-5-6",
    max_tokens=1024,
    messages=messages,
)

for block in response.content:
    if block.type == "text":
        print(block.text)
```